A skill's version value is compared as written in self-hosted Claude Managed Agents releases after 0.17.0. When a coordinator and its subagents write the version of one skill differently, sessions don't start. This holds even for `latest` against the newest version number: the two count as different. Choose a single value for the skill, use it in the coordinator and every subagent, and then point the coordinator to the updated subagents.